AI Fluency for Scientists, the beta course on Claude Academy, is built from short lessons. Each one takes 2 to 7 minutes. Most of them are hands-on exercises in Claude, which means the learner spends the majority of lessons working in Claude directly and trying things out there.